**Setup-issued server certificates and MCP tunnel corrections**

A setup-issued server certificate is one that the setup component of a Claude Enterprise MCP tunnel creates. With such a certificate, deploying a corrected domain or ID takes two actions: remove the stored domain, then run setup again. Both are required even when only the tunnel ID was wrong. Setup needs no valid setup token for this run unless you got one for the correct tunnel. If it fails, correct the setup error and repeat the command or sync. Research preview tunnels need release 3.0.0 or later.